The `/client-comms-log` skill in Anthropic's legal-clinic plugin (repository anthropics/claude-for-legal) writes each case's log to `~/.claude/plugins/config/claude-for-legal/legal-clinic/client-comms/[case-id]/log.md`. When that file does not exist yet, the skill creates it with a header holding the case name, case ID, client and opened date:

```markdown
# Communications Log — [case name]

**Case ID:** [case-id]
**Client:** [name]
**Opened:** [YYYY-MM-DD]

Append-only. Most recent at top.

---
```

New entries are then prepended, so the latest contact sits first.